A backend developer at a logistics firm has an agent whose instructions have grown so long that she no longer knows where a new piece of logic should live. She wants to know whether anyone from Anthropic has taught a session on this choice.

Karan Sampath of Anthropic was the presenter of a workshop on it at Code w/ Claude 2026 Tokyo. Its title was "Tool, skill, or subagent? Decomposing an agent that outgrew its prompt", and it was scheduled for 14:00–14:45 Japan Standard Time, among the afternoon sessions. The workshop addressed her question directly, and its description opened with it: "When does logic belong in a tool, a skill, or a subagent?" Those three are the places where the logic of an overgrown agent could be moved, and the workshop offered a decision framework for choosing among them.